One real task teaches a user more than five toy ones, by Anthropic's reckoning. For that reason, someone trying Claude Cowork should begin with actual work instead of a trivial demonstration, even though the pull toward an easy test is strong. The recommendation is among the best practices and tips in Anthropic's Claude Cowork Product Guide.